Problems that usually needed 10-15 minutes of manual scanning were resolved 3x as quickly once Anthropic's Security Engineering team began supplying stack traces and documentation to an agentic coding tool that traced control flow during incidents. For context when debugging production issues, the team relied on markdown runbooks and troubleshooting guides condensed from multiple documentation sources, often a more efficient route than searching full knowledge bases. Anthropic's July 24, 2025 article attributed both practices to the team's use of Claude Code.